A research director is writing onboarding notes for new hires and wants a table of what must already exist before each step of an AI-assisted company report begins.

Anthropic's initiating-coverage skill, in the equity-research plugin of the financial-services GitHub repository, sets this input check separately for each of its five tasks. Task 1, company research, needs no verification because it is independent. Task 2, financial modeling, checks that historical financials are available. Task 3, valuation, checks that the financial model exists and is accessible. Task 4, chart generation, checks that both the Task 2 model and the Task 3 valuation exist. Task 5, report assembly, checks that Tasks 1, 2, 3 and 4 are all complete. The checks exist because, according to the skill, a task run without its inputs wastes time, yields low-quality output and has to be redone.